S&P Global identifier resolution, the process that matches a company name to a legal entity, is described in the funding-digest skill as case-insensitive but spelling-sensitive. Capitalization does not matter, so "openai" resolves the same as "OpenAI". Spelling and punctuation do matter: "Character AI" may fail where "Character.ai" succeeds. For doubtful cases the skill recommends passing the `company_id` instead, a value in a form like `C_1829047235`, and it describes that ID as guaranteed to resolve.